The replacement containers are gone and the original ones still serve, yet the problem may not be over. Both Compose projects in a no-gap change to a Claude Enterprise MCP tunnel run from one directory, so a restart of the first project reads whatever edit made the second one fail. Whenever the new proxy, the new tunnel client or the tool-call test (steps 2–4) fails its check on Docker Compose, fix or reverse the edit immediately. Pair that with `docker compose -p "${NEW:?}" down`, which removes the new project named in `NEW` and must run before the next try.